An elevator-maintenance assistant looks up service records when Claude asks for them. The records come back as Java objects, and the developer has been gluing their fields into a string before replying. The Anthropic Java SDK's beta messages API accepts the object directly: `BetaToolResultBlockParam.Builder.contentAsJson(Object)` passes the result of a tool, meaning an app function that Claude requested, back to Claude.

```java
BetaContentBlockParam result = BetaContentBlockParam.ofToolResult(
    BetaToolResultBlockParam.builder()
        .toolUseId(toolUseBlock.id())
        .contentAsJson(callTool(toolUseBlock))
        .build());
```

Here `toolUseBlock` is the `BetaToolUseBlock` holding Claude's request, and `callTool` is the app's own method, which runs the lookup and returns an `Object`. The request's `id()` goes into `toolUseId(...)`. Wrapping the block with `BetaContentBlockParam.ofToolResult(...)` makes it ready for the next user message, which carries one such result for each request and is added with `addUserMessageOfContentBlockParams`.